**Release checklist: running a Java job that calls the Claude API on a shared server**

A nightly job built on the Anthropic Java SDK is moving to a machine where several people have accounts. Check these items before the first scheduled run.

**1. The credential comes from the environment.** Export `ANTHROPIC_API_KEY` for an API key, or `ANTHROPIC_AUTH_TOKEN` for an access token. Do not launch the job with `-Danthropic.apiKey=...`, since other users of the same computer might be able to read the command line and see the secret there.

**2. No leftover system property hides the variable.** The SDK reads each setting under two external names, and when both are present the system property wins over its matching environment variable. The pairs are `anthropic.apiKey` and `ANTHROPIC_API_KEY`, `anthropic.authToken` and `ANTHROPIC_AUTH_TOKEN`, and `anthropic.baseUrl` and `ANTHROPIC_BASE_URL`. An old `-D` flag in a start script therefore overrides the value that you just exported.

**3. The base URL is the intended one.** With nothing set, requests go to `"https://api.anthropic.com"`. The two credential options have no default value. In code, the same three settings are the builder methods `apiKey()`, `authToken()` and `baseUrl()`.

**4. The job builds a single client.** Each client carries a connection pool and thread pools, and these are more efficient when all requests share them. Create the client once at startup:

```java
AnthropicClient client = AnthropicOkHttpClient.fromEnv();
```

**5. The exit path waits for outstanding work.** If the job makes asynchronous calls, let every one of them finish before the client is closed. A call that is still in progress when the client closes can fail with `RejectedExecutionException`.